How long one person is in a trial differs from how long the trial lasts, so Claude reports both. The individual's timeline covers screening (up to X days), treatment and follow-up (each in weeks or months) and total participation (in months). The trial's timeline covers enrollment, treatment/intervention, follow-up and the overall total, each counted in months. Anthropic's clinical-trial-protocol skill, in the anthropics/healthcare GitHub repository, names these Synopsis rows Participant Duration and Study Duration.